Five levels, `low`, `medium`, `high`, `xhigh` and `max`, make up the complete range of the effort setting that developers can choose from on Claude Opus 5. Anthropic identifies this setting as the model's main control. The choice of level also affects thinking, which Claude Opus 5 turns on by default and lets developers disable only up to effort `high`.